Letting the Claude API discard stale reasoning is an option after older screenshots are cut from a computer use history on a model with preserved thinking. It is not a one-time switch: starting with the first request whose history was pruned, every request repeats the configuration. That configuration has three parts, namely `thinking.type` set to `"adaptive"`, the beta header `thinking-binding-controls-2026-08-01`, and `thinking.block_binding.prefix_mismatch_behavior` set to `"drop_block"`. The option does not work for requests whose thinking type is `"between_tools"` or `"disabled"`.